**Worked example: where each input and output goes in the Month-End Closer**

Suppose a team has deployed the Month-End Closer managed-agent template from Anthropic's anthropics/financial-services GitHub repository and is closing one entity's books for one period. Several items turn up, and each has a defined place in the template.

*A vendor statement and a set of supporting invoices arrive.* The template regards both kinds of document as untrusted, so they go to `ledger-reader`. That worker can use `Read` and `Grep` and nothing else, and it has no connectors, so it can examine the files but has no tool for writing or editing them.

*The `gl-reconciler` agent has verified some breaks.* A break is a discrepancy found in reconciliation. `gl-reconciler` passes verified breaks along in a `handoff_request` event, and the Month-End Closer folds them into its close commentary.

*The deliverable has to be written.* This falls to `poster`, the template's Write-holder, whose tools are `Read`, `Write` and `Edit`. Like `ledger-reader`, it has no connectors; unlike `ledger-reader`, it never touches the untrusted invoices or statements. Its output is a workbook named for the entity and period:

```
./out/close-package-<entity>-<period>.xlsx
```

*Journal entries (JEs) are drafted.* Despite the worker's name, `poster` does not post them. The drafts are staged and are not entered into the general ledger (GL).